# Choosing a credential mode for `AnthropicGoogleCloud`

`AnthropicGoogleCloud`, the Anthropic Python SDK client for Claude on Google Cloud, can authenticate in three ways or skip authentication altogether.

**Start with Application Default Credentials (ADC).** They are the recommended mode and need no credential argument. The client discovers them with `google.auth.default()` on its first request and keeps them cached for its lifetime. Choose ADC after `gcloud auth application-default login`, with `GOOGLE_APPLICATION_CREDENTIALS`, under workload identity on GKE or Cloud Run, or where the GCE/Cloud Functions metadata server is present.

**Pass `credentials` to name a specific identity**, such as a service account. The client refreshes this `google.auth` Credentials object as needed and takes `project` from the service account when you omit it.

```python
from google.oauth2 import service_account
from anthropic import AnthropicGoogleCloud

credentials = service_account.Credentials.from_service_account_file(
    "service-account.json",
    scopes=["https://www.googleapis.com/auth/cloud-platform"],
)
client = AnthropicGoogleCloud(
    location="us-central1",
    workspace_id="wrkspc_...",
    credentials=credentials,
)
```

**Pass `token_provider` when a sidecar, proxy or broker already mints tokens** and the SDK should not talk to `google.auth` at all. It is a callable that returns a GCP access token, and it runs on every request, which lets it handle refresh internally.

```python
client = AnthropicGoogleCloud(
    project="your-gcp-project",
    location="us-central1",
    workspace_id="wrkspc_...",
    token_provider=lambda: my_token_broker.fetch(),
)
```

On `AsyncAnthropicGoogleCloud` the provider may be async or return an awaitable, and a sync provider is run off the event loop.

**Set `skip_auth=True` only behind a pre-authenticated proxy.** The client then attaches no token. This argument has no environment variable and cannot be combined with the credential arguments.

When several sources are available, the first match wins: `token_provider`, then `credentials`, then ADC.